To read a flagged message that was sent with a user profile, the choice of credential matters on Claude Platform. An access token fails with a 404 error in the Safety Cases API (beta), where organizations read the messages listed in a Safety Case from Anthropic. The credential that may succeed is an Enterprise Admin API key, although only some such keys have this ability, and only in some organizations.